# Design note: a transcript viewer for Claude Managed Agents threads on Amazon Bedrock

This internal tool shows the events of one session thread, fetched from the beta List Session Thread Events endpoint for Claude Managed Agents on Amazon Bedrock.

**Credentials.** The backend follows the endpoint's sample curl request, which authenticates with AWS credentials. Requests go to `https://bedrock.$AWS_REGION.amazonaws.com` and are signed with AWS SigV4, using `--aws-sigv4 "aws:amz:$AWS_REGION:bedrock"`. The access key ID and secret access key are passed through `--user`, and the session token travels in the `x-amz-security-token` header.

**Message rows.** The row layout is based on a sample `user.message` event. That event has an `id` that begins with `sevt_`, which the viewer uses as the row key. Its `content` is an array of blocks shaped like `{"type": "text", "text": "..."}`, so the renderer iterates over blocks instead of expecting one string. The `processed_at` timestamp, such as `2026-03-15T10:00:00Z`, fills the time column, and `type` selects the row style.

**Sender column.** In the sample event, `sent_by` describes an AWS IAM role:

```json
{
  "arn": "arn:aws:iam::111122223333:role/ExampleRole",
  "role_id": "AROAEXAMPLEID",
  "type": "role_actor"
}
```

When `sent_by.type` is `role_actor`, the viewer prints the `arn` and shows `role_id` beside it.

**Tool rows.** A built-in tool call can report its result under either of two event types, `agent.tool_result` or `user.tool_result`. The viewer maps both to one tool-result row style, so a result is displayed whichever type it arrives as.